**Decision guide: which Canva workflow does canva-creator use for an account?**

Anthropic's small-business plugin contains a skill called canva-creator, and its Canva Connect API reference ties each generation workflow to the user's Canva tier.

**Is the account Enterprise?** Then autofill is available. Enterprise is the only tier that can read brand templates, autofill them and upload assets to the brand kit. Autofill takes a brand template, fills in its variable fields and produces a new design. Claude sends `POST /autofills` with a `brand_template_id`, a `title` and a `data` object, in which each field has a shape like `{ "type": "text", "text": ... }` or `{ "type": "image", "asset_id": ... }`. The call returns a queued job. Polling `GET /autofills/{job_id}` until `status == "success"` yields `result.design.id`, the ID needed for export.

**Is the account Pro or Teams?** Then generation is semi-manual, since these tiers have no direct "copy template" endpoint. The workflow runs as follows:

1. Claude lists designs by name with `GET /designs?ownership=any&query={template name}`.
2. The user sees the top 3 results and confirms.
3. Claude creates a blank design of the right dimensions using `POST /designs` with `asset_type`, and explains what must be changed by hand.

In this division of labor, Claude builds the design shell and populates whatever the API allows. The user applies the brand-specific edits inside Canva and returns the design ID so that the design can be exported. Pro and Teams accounts can upload user assets, as Enterprise accounts can.

**Is the account Free?** The reference's tier table gives it the two abilities that every tier shares: creating designs and listing its own designs. User asset upload, brand kit upload, brand template reading and autofill are not available on Free.